**When an MCP server connects mid-conversation**

An MCP server or plugin may connect after a Claude conversation has begun, or an application may need to add or withdraw a tool. Editing `tools` for a non-deferred tool would invalidate earlier thinking on Claude models with preserved thinking, including Claude Sonnet 5.6 and Claude Fable 5.2. The Claude API alternative is to append a system message and send the beta header matching the situation. That message carries a `tool_addition` block to add a tool or a `tool_removal` block to remove one.